**Claude for M365 makes me log in to my Claude account every single time I open it. What should I look at?**

A prompt on every launch of the add-in or the browser probably means that the browser or device is not keeping the storage where the sign-in is saved. Normally a claude.ai sign-in lasts 27 to 30 days unless it ends sooner, for example through revocation. Check these five causes:

1. Blocked third-party storage, in Office on the web.
2. Using Safari, in Office on the web.
3. Private browsing, in Office on the web.
4. A browser setting or policy that clears site data on exit or uses temporary profiles.
5. Profile cleanup on desktop, such as a virtual desktop that discards the user profile or cleanup that deletes Office's add-in storage.